**Seeing how Dreaming changes a memory store**

To learn how a dream's output differs from the live memory store an agent has been writing, Anthropic's "Agents that remember" workshop proposes two experiments for Claude Managed Agents. One varies the input: run more sessions with the store attached, dream over those, and look at how the memories were modified. The other varies the steering prompt and reruns the job, checking the effect on file organization. In the `ant` CLI that prompt is the `--instructions` flag of `ant beta:dreams create`.